# Worked example: reading two outcome evaluation cycles

In the Claude API's Managed Agents beta, an outcome describes what the agent should produce, and a grader evaluates the deliverables against a rubric. Suppose that `GET /v1/sessions/{session_id}/events` returns these four events for one outcome.

| Event `type` | `iteration` | `result` |
|---|---|---|
| `span.outcome_evaluation_start` | 0 | |
| `span.outcome_evaluation_end` | 0 | `needs_revision` |
| `span.outcome_evaluation_start` | 1 | |
| `span.outcome_evaluation_end` | 1 | `satisfied` |

Row one opens a cycle. It carries the outcome's `outc_` ID in `outcome_id`, and its `iteration` is 0 because counting starts at zero with the first evaluation.

Row two closes that cycle. It repeats `iteration` and `outcome_id`, and its `outcome_evaluation_start_id` equals the `id` of row one. The verdict `needs_revision` means that the criteria were not met, and `explanation` describes which ones failed and why. This is the only verdict that leads to another cycle.

Row three has `iteration` 1, the re-evaluation after the first revision. Row four reports `satisfied`: the criteria were met and the session goes idle.

Three other terminal verdicts were possible. `max_iterations_reached` means that the evaluation budget ran out with criteria unmet, and one final acknowledgment turn follows before idle. `failed` means that the grader found the rubric does not apply to the deliverables. `interrupted` means that the user sent an interrupt during evaluation.

Each end event has a `usage` object summed over all grader model requests in its cycle, with `input_tokens`, `output_tokens`, `cache_creation_input_tokens` and `cache_read_input_tokens`. Its optional `speed` field, `standard` or `fast`, is the tier actually used. It mirrors `usage.speed` on `/v1/messages` and is present only when the fast-mode beta is active.